`verify_quote` is a tool of the Descrybe Connector, which the Descrybe Legal Engine plugin in the Claude marketplace provides. According to the plugin's listing, the connector can verify quoted language against known cases. Quote verification is one of several legal research abilities that the connector gives Claude for working with U.S. primary law, along with searching cases and retrieving opinion passages.